**Credentials behind `--push-outcome-on-release`**

The `--push-outcome-on-release` flag on a Claude Code self-hosted runner triggers a best-effort push of a session's outcome branches before the runner releases the session. That push authenticates with the runner host's own git credentials. The same is true on a runner that uses Anthropic-managed git, which doesn't change whose credentials this push relies on. Runners are part of self-hosted environments, in public beta on Team and Enterprise plans.